**Q: InputJsonEvent in a Claude tool-use stream: what's in it? Do I have to concatenate the pieces myself?**

An `InputJsonEvent` is the event the Claude API stream uses for tool arguments, and it has two key properties:

- `partial_json` is one chunk of JSON, representing part of the tool arguments.
- `snapshot` is the cumulative JSON built up from every chunk received so far.

Because `snapshot` already accumulates the chunks, you don't need to join them by hand. Read `partial_json` when you care about only the newest piece, for example to print it as it arrives. Read `snapshot` when you want the current state of the arguments as a whole.